# FAQ: new fields and entries that your parser may meet

These answers cover the Claude Agent SDK for TypeScript, versions 0.3.337 to 0.3.346.

**How can I tell that the Read tool returned only some cells of a notebook?**
Look for `part` in the notebook output. This optional field, added in 0.3.346, contains `firstCell` and `totalCells` and is set when `cells` doesn't hold the entire notebook.

**What is `notText` in Read's file output?**
It is another optional field from 0.3.346. It explains why the Edit and Write tools would refuse that file.

**Why did my snapshot of the slash command list change?**
Version 0.3.346 reordered both `supportedCommands()` and the `slash_commands` list in the init message. The most used of Claude Code's own commands, `/compact` among them, now lead that group. A test that depends on position can break, so look commands up by name.

**Can a hook learn the model and the context window?**
Version 0.3.345 added `model` and `context_window` to `BaseHookInput`, the base type of hook input. Either may be missing, because both are optional. That release also added `permissions.webFetchAllowRulesSkipAsk` and `sandbox.allowManagedExcludedCommandsOnly` to the `Settings` type.

**What are the `api-request-route` entries in my transcripts?**
They name the API provider that a conversation may have used. Version 0.3.337 began writing them to transcripts and to session stores.

**Does a forked session keep those entries?**
It does, because `forkSession` copies them.